**Calling `ZoomMtgEmbedded.createClient()` at the top of my React component body should be harmless, shouldn't it?**

It isn't. Code in the component body runs on every render, so the Zoom Meeting SDK Web client gets recreated each time, leaving multiple SDK instances and memory leaks. The troubleshooting guide in the partner-built Zoom plugin (anthropics/knowledge-work-plugins) fixes this by keeping the client in a `useRef` and creating it inside a `useEffect` with an empty dependency array, and only if the ref is still empty.

```javascript
function App() {
  const clientRef = useRef<typeof client | null>(null);
  
  useEffect(() => {
    if (!clientRef.current) {
      clientRef.current = ZoomMtgEmbedded.createClient();
    }
  }, []);
}
```